Letting staff read transcripts and review files in an Enterprise Frontier Safeguards (EFS) Amazon S3 bucket leaves the Terraform-created resources untouched; only each user's IAM policy changes. Since the bucket's KMS key also encrypts the files of retained data, confine S3 grants to `transcripts/` and the review folders. Opening a file takes `s3:GetObject` plus `kms:Decrypt`, and browsing takes `s3:ListBucket` with an `s3:prefix` condition. For version history, add two equally limited permissions, `s3:ListBucketVersions` and `s3:GetObjectVersion`.